**Late results carry the output**

A late result is a `tool_result` sent for an async call after its first running result (the one with `"status": "running"`). With async tools on the Claude API, on a model that supports them, late results are where the work's output goes. The first running result isn't the place for it. When several calls are running at once, repeat the work's ID in every late result, which can help Claude match the output to its call.

```json
{ "type": "tool_result", "tool_use_id": "toolu_01", "content": "Job 12: 227 passed, 1 failed: test_login" }
```